**Comparison: four Claude models and their thinking-off behavior**

On the Claude Messages API, a request asks Claude to skip its preliminary reasoning, called thinking, through the `thinking.type` field. The table sets four models side by side. Effort, in the third column, is the separate setting that a developer lowers for faster or cheaper responses.

| Model | Off value | Effort condition | Result |
| --- | --- | --- | --- |
| Claude Haiku 5.5 | `"disabled"` | `high` or lower | No thinking at any point in the turn |
| Claude Opus 5 | `"disabled"` | `high` or lower | No thinking at any point in the turn |
| Claude Sonnet 5.5 | `"between_tools"` | `high` or lower | No up-front thinking |
| Claude Sonnet 5.6 | None | Not applicable | Always thinks |

The two values differ in what comes back. When Claude Haiku 5.5 (`claude-haiku-5-5`) receives `"disabled"`, its response is made of text and tool calls and nothing else. Claude Sonnet 5.5 (`claude-sonnet-5-5`) with `"between_tools"` drops the reasoning at the start of the turn, yet its progress updates continue to arrive as thinking blocks. A `"between_tools"` request that includes no tools gets plain text only, so the difference can show up only when tools are involved.

Claude Sonnet 5.6 is the case where neither value works. Despite the close version number, it does not share the option that Claude Sonnet 5.5 has. A team bringing a thinking-off workload to Claude Sonnet 5.6 should begin at `low` effort.